**One rule for an MCP server, exceptions for single tools**

A developer may want most of an MCP server's tools switched off and only one switched on. In the Claude beta Messages API, the `mcp_toolset` definition handles this with a server-wide baseline plus exceptions listed by tool name. The baseline goes in `default_config`, and the exceptions go in the `configs` map. Either place can set the boolean `enabled`, the boolean `defer_loading`, both, or neither.

```json
{
  "type": "mcp_toolset",
  "mcp_server_name": "calendar",
  "default_config": {"enabled": false},
  "configs": {"list_events": {"enabled": true}}
}
```